The asystent skill in the Lawtern plugin for Claude is the entry point for work with Polish and EU law. It applies when a request is general or covers several fields of law at once. According to the marketplace listing, asystent identifies the task, establishes which facts are missing and leads to the appropriate Lawtern skill. Like all Lawtern answers, its replies are informational and do not constitute legal advice.